**Adding, reading, changing and removing a Zoom Phone device**

An integration that adds a device to Zoom Phone, fetches its details, changes it and later deletes it touches four API endpoints, and each one has its own granular OAuth scope. The Zoom plugin's granular scopes reference, in the anthropics/knowledge-work-plugins repository, pairs those steps with the actions write, read, update and delete on one resource. In order, the scopes are `phone:write:device`, `phone:read:device`, `phone:update:device` and `phone:delete:device`, completed by `:admin` or `:master`.

```
phone:write:device:admin
phone:delete:device:master
```